**Where in the Claude Console is the policy for new workspaces?**

*I'm new to administering Claude Platform. I was asked to edit the organization rule that controls Enterprise Frontier Safeguards settings for newly created workspaces. Where is it?*

Open the Data retention page in the Claude Console at platform.claude.com/data-controls/retention. At the top of that page, select **Organization**, and then find **Policy for new workspaces**. You use the same place to set the policy the first time and to change it later.

The selector at the top of the page also switches to individual workspaces, which is how you turn on Enterprise Frontier Safeguards (EFS, in beta) for one that already exists. The policy is organization-wide, so make sure **Organization** is the selection when you look for it.